# Worked example: a thesis project crosses the context window limit

Mara, a graduate student on Claude's Pro plan, keeps her thesis reading in one Claude project. Pro is one of the paid plans that include retrieval augmented generation (RAG) for projects, along with Max, Ultra, Team, and Enterprise.

**Building the collection.** She renames each paper before uploading it, so `download(7).pdf` becomes `coastal-erosion-field-survey.pdf`. Clear, descriptive filenames like this help Claude understand and retrieve the right information more effectively.

**Reaching the limit.** After another batch of papers, her project knowledge approaches the context window limit. A visual indicator now shows that the project is RAG-enabled. Mara configured nothing, because RAG turns on automatically when a project approaches or exceeds that limit.

**Asking a broad question.** She types, "Which papers discuss sediment sampling methods?" Claude uses the project knowledge search tool. With RAG on, it searches her uploaded documents and retrieves only the information most relevant to the question, instead of loading the whole collection into memory at once.

**Narrowing the search.** Her next question names a file: "In coastal-erosion-field-survey.pdf, how were the sampling sites chosen?" Referencing a document by name helps Claude focus its search, and the descriptive filename is easy for her to cite.

**Trimming the project.** Once the literature review is finished, Mara removes most of the background papers. The remaining knowledge falls below the context window threshold. At that size, Claude can automatically convert the project back to context-based processing.